Claude for Manufacturing, the manufacturing plugin on the claude.com marketplace, includes these skills among its contents: breakdown-diagnosis, breakdown-to-next-report, custom-connector, customer-inquiry-intake, daily-production-report and data-consolidate. Each skill is aimed at a particular piece of plant work, from diagnosing a machine that has gone down to producing the morning production report or joining plant data into one working dataset.